A bicycle-shop chain reorders parts with an agent hosted on Claude Managed Agents. The agent gets guidance from a second model and was configured for speed. To upgrade it, a developer plans to change one model name, as she did in her Messages API scripts.

Managed Agents has its own steps for moving an agent to a new model, and those apply here in place of the Messages API migration guidance. Moving to Claude Fable 5.2 or Claude Mythos 5.2 adds two items beyond the agent's own model.

The second model is the advisor, and its `model` is another name to update. Set it to `claude-fable-5-2` or `claude-mythos-5-2` when changing the agent's model, since a Claude Fable 5.2 executor (the model being advised) needs one of those two as its advisor.

If the agent's `model` object contains this setting, remove it too:

```text
speed: "fast"
```